An MCP (Model Context Protocol) server supplied by a plugin can be told apart in Claude Code telemetry even when detailed logging is off. The connection record retains `is_plugin`, `plugin_id_hash`, and `plugin.name`, although a plugin name from outside Anthropic shows up as `"third-party"`, and both the error message and `server_name` are left out. Setting `OTEL_LOG_TOOL_DETAILS=1` gives the detailed record: each connect, disconnect, or failed connection comes with `server_name`, `transport_type`, `server_scope`, and error detail. The OpenTelemetry event in both cases is `mcp_server_connection`.